**Q: My understanding is that the corporate-legal board-minutes skill copies our company's own style of minutes instead of using a standard template. Is that right?**

Yes. Step 4 of the board-minutes skill, in Anthropic's claude-for-legal GitHub repository, directs Claude to draft in your house format and says, "Do not default to a generic format." The house format is read from the plugin's configuration file:

```
~/.claude/plugins/config/claude-for-legal/corporate-legal/CLAUDE.md
```

The template is your seed minutes, the documents from which the plugin learned your format. Claude is to replicate four aspects of them: the structure, the header, the resolution language and the level of discussion detail.